**Q: Set our org's session idle timeout to 60 minutes in Claude for Government. Tenant has 30. Nothing changed. Bug?**

It's working as designed. The session idle timeout is a restriction, a kind of Config setting that acts as a limit. Each level below the tenant can tighten a restriction but cannot loosen it from what the levels above have set, and the tightest of those values takes effect.

With the tenant at 30 minutes, your organization's 60 has no effect, while a value of 15 would apply. There is one exception: values set below a lock don't apply at all. If the tenant administrator had locked the timeout by choosing **Must use this value**, even a tighter organization value like 15 would be ignored.